**Preparing code for review with small commands**

Getting code ready for review involves formatting, linting, testing, generating coverage and writing a summary. In Claude Code each job can be its own simple slash command: `/format-code` just formats, `/lint-code` just lints, `/test-all` just tests. A meta-command then calls for `/format-code`, `/lint-code`, `/test-all`, `/coverage-report` and `/review-summary` in that order and compiles their results into review materials. Anthropic's plugin-dev command-development skill presents this arrangement in `advanced-workflows.md` under the name command chaining.